Fixing a typo in a Claude Platform workspace's name and shutting that workspace down for good start from the same spot in the Claude Console, so read before clicking. The typo, or a color change, calls for **Edit details**. Shutting down is **Archive workspace**, an irreversible step that also archives the workspace's Developer API keys. No rename, archive, or delete is allowed for the default workspace. Both commands are in the workspace's three-dot **More actions** menu.